# Questions and answers on the productivity plugin's connectors

**What is the productivity plugin?**
It is a plugin in Anthropic's `anthropics/knowledge-work-plugins` GitHub repository that provides a task list, workplace memory and a visual dashboard. It is primarily designed for Cowork and also works in Claude Code.

**Which kinds of outside tool does it refer to?**
There are six. Chat, email and calendar are written in plugin files as `~~chat`, `~~email` and `~~calendar`. Knowledge base, project tracker and office suite are written as `~~knowledge base`, `~~project tracker` and `~~office suite`. These `~~` names are placeholders for the tool connected in each category.

**Why do the workflows not name products?**
The plugin's CONNECTORS.md says that plugins are "tool-agnostic". Workflows are described by category (chat, project tracker, knowledge base and so on) instead of by specific product.

**Where are actual products set up?**
The `.mcp.json` file of the plugin pre-configures specific MCP servers, which are the servers that connect tools. Those choices are not exclusive, since any MCP server in a given category works.

**What serves email, calendar and office suite?**
Microsoft 365 is the included server for all three, so it covers half of the six categories.

**Are alternatives named for those three categories?**
No. CONNECTORS.md lists no other options for `~~email`, `~~calendar` or `~~office suite`, whereas chat, knowledge base and project tracker each have alternatives listed. The general statement that any MCP server in a category works is made without an exception for these three.